A plumbing supplier's sales coordinator, Elise, inherits an old spreadsheet of customer phone numbers and wants to know which are still valid and what kind of line each one is before texting anyone.

The Sent connector for Claude includes a phone number lookup, exposed as the tool `numbers.lookup`. For a given number it checks validity, carrier, line type, country, VoIP status and porting details. The Sent listing states that each lookup is paid, so the cost grows with the number of entries Elise checks. With several hundred rows in her spreadsheet, she may prefer to ask Claude to look up only the numbers she doubts.